Hundreds of laptops at a civil-engineering firm browse through a gateway that decrypts outgoing HTTPS. A developer linking Claude to drawing-archive tools from one Linux host wants that link left encrypted, and the network team worries that an exception would open a gap for every laptop.

An MCP tunnel in Claude Enterprise supports a narrow exception. With a forward proxy that intercepts TLS, the firm can exempt the tunnel client by excluding two hostnames from interception: `elm.relay.anthropic.com` and `maple.relay.anthropic.com`.

The exemption should apply only to the tunnel stack's egress addresses, here the address of that one host. Inspection then still covers the laptops and other machines, as does Tenant Restrictions, Claude's network-level access control, if the firm uses it. In that case `api.anthropic.com` stays under interception, and the organization that owns the tunnel must be in the Tenant Restrictions list.